**`MCP_LOG_FILE`, proxy variables and `MCP_AUTO_OPEN_ENABLED`**

`MCP_LOG_FILE` names a file to which the MCP Inspector web backend appends its structured log, written as JSON lines. `HTTPS_PROXY`, `HTTP_PROXY` and `NO_PROXY` provide standard proxy routing for the backend's outbound MCP connections. `MCP_AUTO_OPEN_ENABLED` set to `false` stops the browser from opening at launch.

```bash
MCP_LOG_FILE=./inspector.log MCP_AUTO_OPEN_ENABLED=false mcp-inspector --web
```